Two ways of testing a farm's irrigation-scheduling agent are on the table. One returns a single score per run. The other also stores the Claude agent's calls to the soil-moisture tool and the field notes that it wrote and later read back. The single score is simpler, and the developer leans toward it.

For iterating with the `/claude-api hillclimb` workflow, where variants of an app are compared on a fixed eval, the second is preferable because its mechanism is inspectable. A black-box delta, a score difference with no visible cause, can't be attributed to anything, and it may not generalize.

With the richer eval, a winning variant can be explained. A tool-call trace might show it checking moisture before scheduling, or an artifact that it wrote and reused, such as the field notes, might show what it carried forward.